**What did 2.1.319 change for Claude in Chrome?**

Claude Code 2.1.319 made two improvements to Claude in Chrome. The first concerns reconnection: after a brief disconnect, it waits up to 6 seconds for the session's own browser to come back before it picks another browser. A short drop therefore gives the original browser time to return.

The second concerns output size. Results from `javascript_tool` of up to 60,000 characters now stay in the conversation instead of being saved to a file. A script result within that limit remains right in the conversation.